**Who's allowed to submit a plugin to Anthropic's directory? Asking for two cases: my personal account and my company's Team plan.**

In both cases, the submission has to come from a paid claude.ai plan. That is the basic requirement for Anthropic's directory, the catalog of plugins and connectors that users browse on claude.ai and in Cowork.

Your company's case has a second condition. On Team and Enterprise plans, being a member isn't sufficient by itself: the person submitting also needs a role that can submit, such as Owner. Confirm your plan and role before you open the developer portal at claude.ai/directory/manage. Without them, you can still publish a Claude Code plugin through your own marketplace, which involves no submission form.